A developer of a podcast transcription service is connecting GitHub Actions to the Claude API. He is about to copy GitHub's signing keys into his Terraform files so that workflow tokens can be verified.

Pasting keys creates a maintenance job. In Workload Identity Federation, a federation issuer represents the service that signs identity tokens. Its `jwks` attribute accepts inline keys, but those rotate only when someone changes the Terraform configuration. The recommended route is to avoid inline keys and let the issuer find its signing keys through OIDC discovery.

With the Anthropic Terraform provider, this resource gets GitHub's keys through discovery:

```hcl
resource "anthropic_federation_issuer" "github" {
  name       = "github-actions"
  issuer_url = "https://token.actions.githubusercontent.com"
}
```

If his organization already has an issuer for GitHub Actions, he shouldn't create another. He imports the existing one into Terraform and sets `name` to the name it already has.